Aisha, a platform administrator, granted a service account access to an internal endpoint, yet every call is refused with a 403. She has rechecked the grant twice and it looks correct.

Anthropic's On-Call Kit covers this pattern in its deploy-rollout triage reference, a worked example with fictional incidents. When a receiver returns 403 on a call that "has the right permissions" and the caller authenticates through a proxy or impersonation hop, it usually means the receiver sees the last hop's identity, not the originator's. The question to ask is "what principal actually arrives?", not "what did I configure?", where a principal is the identity presented with the call.

Aisha should pull the receiver's auth log and read the actual identity. She then fixes the grant for that principal, scoped to the one path it needs.